**Q: A colleague told me that Gradient Labs can automate close to 80% of support and operations tasks using Claude, and that its product is meant to run inside regulated banks. Did she get that right?**

Yes, that matches what Anthropic's case study on Gradient Labs says. It credits Claude with giving the company the flexibility to automate almost 80% of tasks within customer support and operations functions. It also lists, among the things Gradient Labs achieves with Claude, an AI Agent platform that is safe and compliant to work in regulated banks. The "almost 80%" figure refers to tasks, and it is separate from the 80-90% resolution rate that the case study reports for automated customer support.